Someone maintaining a small open source library keeps several projects side by side on one machine. She wants an AI assistant to edit freely inside the library's folder while leaving its neighbors untouched. Claude Code's sandboxed bash tool, introduced by Anthropic on October 8, 2025, enforces this through filesystem isolation, a boundary on which directories Claude can access or modify. It allows read and write access to the current working directory and blocks the modification of any files outside it. Starting from the library's folder therefore gives Claude room to work there while the other projects can't be modified. The boundary is configurable too: users can choose to allow or disallow specific file paths when the default doesn't fit their layout.